**Inspecting an advisor consultation after it has finished**

Nothing forces you to capture a consultation's details while it is running. In the Claude Managed Agents beta, when a working model asks its advisor model for guidance, the platform opens a short-lived thread, delivers the advice and ends the thread, but the ended thread can still be fetched by its id. A script that runs once the session is idle can retrieve it and read the token counts and cost. Such a finished consultation reports its `status` as `terminated`.